Customer-owned storage, in which Enterprise Frontier Safeguards (EFS, in beta) on Claude Platform uses the customer's own bucket, needs Anthropic Human Review turned off. As a result, people at the customer's organization must review Safety Cases. An organization planning EFS with its own bucket includes those reviewers among the people it needs after setup.